**Q: My guess is that a company like Nuro doesn't leave every safety call to the auto mode classifier in Claude Code and also blocks some commands itself. True?**

That is correct. Anthropic's August 7, 2026 article says auto mode does not run unconstrained at Nuro, the autonomous driving company. Nuro leans heavily on skills, and its engineers deny the most dangerous commands outright in their settings. Recursive deletes are the example given. The classifier, the part of auto mode that evaluates each action and blocks those that look potentially harmful, makes its judgment calls inside those guardrails.